A karaoke app suggests song lists through Claude Platform on AWS, the Anthropic-operated platform reached through an AWS account. Its backend developer can call the API, but he wants the web dashboard with usage charts and doesn't know which credentials open it.

That dashboard is the Claude Console, and access to it is federated through AWS IAM. The IAM principal signing in needs the `aws-external-anthropic:AssumeConsole` permission, so he asks the account administrator for a role that includes it. Then he follows three steps:

1. Assume the IAM role that has `aws-external-anthropic:AssumeConsole`.
2. Open the Claude Platform on AWS page in the AWS Console.
3. Choose a Console role, **Admin** or **Developer**, and click **Sign in**.

The AWS Console then sends him to `platform.claude.com`.